Mei is a hobbyist who customizes her text editor with Lua, and she has just moved to a new Mac. She already uses Homebrew to install software. She wants Claude Code to have code intelligence and diagnostics for her `.lua` files and is looking for the command that gets the needed program onto macOS.

The plugin for this is lua-lsp, a Lua language server plugin for Claude Code in Anthropic's anthropics/claude-plugins-official repository. Its README gives the macOS installation route through Homebrew, as a single command:

```bash
brew install lua-language-server
```

The package name is `lua-language-server`, which differs from the plugin's own name, lua-lsp. Homebrew is the only package manager that the README names for macOS; its other package manager commands are for Linux.